**Why ENG003 appeared before ENG001**

ENG003, ENG001, ENG007 was the sequence of `user_id` inputs in one Claude API response from the Claude Cookbook's expense example of November 2025, run in Python on `claude-sonnet-4-6`. The script Claude wrote had named the same employees as ENG001, ENG003, ENG007 before starting three `get_custom_budget` calls in parallel. The JSON input of each block, such as `{"user_id": "ENG003"}`, showed which employee it concerned, while its position did not match the list. This can happen with Programmatic Tool Calling (PTC): calls launched in parallel from Claude's code may appear as Tool Use blocks in a different order than the code created them.